**Reviewing a pull request: the author pasted our Claude Tag key into a constants file, arguing that the repo is private. Approve?**

Reject it. The Claude Tag API, a beta for Claude Enterprise organizations that configures Claude in Slack, uses an Enterprise Admin API key, and that key must not be checked into source control or shared. It is the organization's credential, and it continues to work after its creator has gone.

Supply it through the `ANTHROPIC_API_KEY` environment variable, so the Python code holds no secret:

```python
client = anthropic.Anthropic()

for workspace in client.beta.organization.claude_tag.slack_workspaces.list():
    print(f"{workspace.id}: {workspace.slack.workspace_id}")
```

Keeping your Claude Tag configuration in version control is a good use of the API. The key is the part that stays out.